Consistency proofs, which show that the Access Transparency transparency log (beta) still extends a checkpoint you hold, have two edge cases in the Compliance API. At the top of the range, a `from` equal to the latest checkpoint's tree size returns the empty proof. At the bottom, a held checkpoint of tree size 0 calls for no proof at all, since every log extends the empty log. In that second case, adopt the latest checkpoint directly.